**Four Misreadings of the Compliance API, Corrected**

**"The Activity Feed lets us read our API traffic."** The Activity Feed logs resource events such as authentication, file uploads, and administrative actions. Prompt text and response text are outside it. Workloads in Claude Console, and Claude API workloads that authenticate with an API key, reveal no message content through the Compliance API; flagged messages that the Safety Cases API returns are the single exception.

**"A local transcript is a record of everything on the laptop."** Local sessions are those that run on users' machines, such as Cowork and Claude Code sessions under a Claude Enterprise account. The Compliance API sees them only through the requests that reach the Claude API. An action that happens on the device and is never sent to the API leaves no trace in the transcript.

**"Feed records can't be lined up with our other logs."** `Activity` records carry fields suited to joining with a security information and event management (SIEM) system. The time key is `created_at`, and the actor keys are `actor.user_id`, `actor.email_address`, `actor.ip_address`, and `actor.user_agent`.

**"Organizations under one parent share everything."** A Claude Enterprise parent organization can have many linked claude.ai and Claude Console organizations, such as a staging one beside a production one. Three things are shared: identity, SSO, and SCIM. Four things remain separate in each linked organization: billing, members, projects, and API keys.